`workflow_run.status_ended` is the Claude Managed Agents (beta) session event that marks the end of a dynamic workflow run. Its `workflow_run_id` field identifies the run, and `result.type` says how the run ended. A Python loop over the session's event stream can use both in one `match event.type` case, where `open_runs` is the client's set of open run IDs:

```python
case "workflow_run.status_ended":
    open_runs.discard(event.workflow_run_id)
    print(f"Run {event.workflow_run_id} ended: {event.result.type}")
```